**Before I build a UI around this, what does a streamed extended thinking response actually look like in sequence? Did the reasoning and the answer come jumbled together?**

Not in the Claude Cookbook's streamed run. That example used the Anthropic Python SDK to send a five-talk scheduling puzzle to Claude Sonnet 5.5 with `thinking={"type": "adaptive", "display": "summarized"}` and `output_config={"effort": "xhigh"}`. The thinking block streamed first and finished, delivering a 777-character summary of the reasoning. The text block with the final answer streamed next, and then the message completed. The handler's markers came out in this order, with the streamed text left out here:

```
--- Starting thinking block ---
[Completed thinking block, 777 characters]
--- Finished thinking block ---
--- Starting text block ---
--- Finished text block ---
--- Message complete ---
```

Have your UI handle a missing thinking block too, since Claude Sonnet 5.5 can decide that a prompt needs no thinking.